# Decision guide: how to get a Claude Code plugin from outside the official marketplace

Claude Code installs plugins from marketplaces, which are catalogs of plugins. The right command depends on what you were given.

**Your organization registers the marketplace through managed settings.** Skip the add step, because you don't add that marketplace yourself.

**You have a plugin name and the marketplace's source, and a session is open.** Add and install together, on Claude Code v2.1.275 or later:

```text
/plugin install deploy-helper --marketplace your-org/plugins
```

A source containing spaces isn't allowed in this session form. From v2.1.339, typing it with a git address such as `owner/repo` installs at user scope (enabled for you in every project on the machine) with no confirmation step.

**You have only a repository address.** In a terminal session on v2.1.337 or later, type `/plugin install` yourself and follow it with a GitHub `owner/repo`, an `https://` clone URL that has no username, or a `git@` address:

```text
/plugin install your-org/deploy-helper
```

No confirmation step precedes this install, so clone the repository and read the plugin's source beforehand. A single-plugin repository installs at user scope, after which Claude Code runs `/reload-plugins`. A repository with several plugins produces a list of names, and you pick one with `/plugin install <plugin>@<marketplace>`.

**The plugin is in your organization's plugin library or your own uploads on claude.ai.** In terminal sessions where plugins sync from your claude.ai account, claude.ai can list these marketplaces, and you add one by its name instead of a source. This route needs v2.1.273 or later. The **Marketplaces** tab of `/plugin` shows them.